Does a given Claude model take image input, structured output, adaptive thinking, effort levels or sampling parameters? A Swift developer who picks a built-in model constant doesn't have to answer, because the constant ships with those answers set correctly. Someone supplying a custom model ID does have to declare them. The beta Claude for Foundation Models package calls these declarations capabilities and attaches them to every `ClaudeModel`.

```swift
ClaudeLanguageModel(name: .sonnet5, auth: auth) // capabilities come with the constant
```